**Claude Academy**

Claude Academy, at academy.claude.com, offers free, self-paced courses. Its catalog includes two courses about Claude Code, Anthropic's agentic coding tool: "Claude Code 101" (https://academy.claude.com/courses/claude-code-101) and "Claude Code in Action" (https://academy.claude.com/courses/claude-code-in-action). The courses are one of the suggested ways to go deeper after installing Claude Code, alongside the Quickstart and the guides to common workflows and best practices.